The choice of model decides which Bedrock listing covers a mid-conversation effort change, the beta feature called per-message effort. Claude Opus 5.5 and Claude Fable 5.1 are supported either way. For Claude Sonnet 5.6, Claude Opus 5.6, Claude Mythos 5.2 or Claude Fable 5.2, the only Bedrock listing with support is Amazon Bedrock (`bedrock-runtime`). For Claude Mythos 5.1 the situation is reversed, and support comes only from the listing named simply Amazon Bedrock.